Google Cloud Storage lifecycle rules do the cleanup of Sealed Safety Data when a Cloud Storage bucket is the customer-owned storage for Enterprise Frontier Safeguards (EFS), which is in beta. Sealed Safety Data means prompts, responses, and model reasoning encrypted in Anthropic's format. The rules belong to the customer's bucket itself. They delete each object of this data after it's 28 days old, and they permanently remove that object at least a day later.